**Q: Can I tell Claude's PR reviewer what my team cares about, or is it stuck with its defaults?**

You can steer it. Code Review for Claude Code, the Team and Enterprise feature that posts findings as inline comments on GitHub pull requests, reads two files from your repository to guide what it flags: CLAUDE.md and REVIEW.md.

Both files are additive. By default, Code Review focuses on correctness, meaning bugs that would break production, and it doesn't focus on formatting preferences or missing test coverage. What you write in CLAUDE.md or REVIEW.md is layered on top of those default correctness checks. Claude treats newly introduced CLAUDE.md violations as nit-level findings, while REVIEW.md, placed in the repository root, holds rules that are specific to reviews.